An epidemiology lecturer is cautious about letting students get statistics from a chat assistant. Her question is simple: when a student asks about deaths from some disease, where does the number come from? For the IHME GBD connector in the Claude marketplace, the listing answers directly: "The connector retrieves results directly from the GBD database; it does not model or generate new values." GBD is the Global Burden of Disease study of the Institute for Health Metrics and Evaluation (IHME). The connector's job is retrieval of results that already exist in that database. It does not run its own model to produce fresh estimates. The lecturer can tell her students that figures the connector returns are GBD database results, and that it should not be asked to invent new ones.